The owner of a chain of fitness studios has pictures of the screens she wants in a mobile app and no written specification. She doubts that images alone are enough for a developer to start from.

One developer has reported doing it that way. Nicole Hedley, co-founder of the AI-native software development company Headstart, described rapid application development with Claude in Anthropic's case study on her company. "I built an entire iPhone app for a client on Friday just using screenshots. It's absolutely mind blowing to me," she said.

The case study offers this as an example of Hedley building entire applications in a fraction of the traditional time, which it links to Claude generating nearly all of the code that Headstart's clients need. It is Hedley's account of a single client app.